`lockfile_id()` is the function that reads a resource's ID from `claude-lock.json` in the Sentry triage Managed Agents quickstart, and `deploy.py` shows how it is used. It applies to new resources too. Adding one means creating one more file, such as `memory_stores/<name>.yaml` or another `vaults/<name>.yaml`, and adding it to the `ant apply` line in `setup.sh`. The new ID then lands in `claude-lock.json`.